After a cut, a summary from your own code or a pause at a compaction token threshold, the turns you keep hold thinking that fails the preserved-thinking prefix check on Claude Fable 5.1. You can delete their `thinking` and `redacted_thinking` blocks yourself and leave the rest intact, or let the Claude API discard the failing blocks. Claude loses that reasoning both ways, and it may spend more output tokens. Letting the API do it means sending `"drop_block"` on every request that includes those turns, with the beta header `thinking-binding-controls-2026-08-01`.

```python
thinking = {"type": "adaptive", "block_binding": {"prefix_mismatch_behavior": "drop_block"}}
```